# Error Handling in the Zoom GraphQL API

The GraphQL reference in the partner-built Zoom plugin for Claude (anthropics/knowledge-work-plugins, rest-api skill) makes one point about failures in Zoom's beta GraphQL API: the HTTP status is always 200. A client cannot learn from the status code whether a query failed. It has to parse the response body and look for an array named `errors`.

The reference's sample failure sets `data` to `null` and contains one error entry with four parts:

| Field | Value in the sample |
|---|---|
| `message` | `"User not found"` |
| `locations` | `[{ "line": 2, "column": 3 }]` |
| `path` | `["user"]` |
| `extensions.code` | `"NOT_FOUND"` |

A JavaScript function named `safeQuery` puts the check in one place:

```javascript
async function safeQuery(query, variables) {
  const response = await fetch('https://api.zoom.us/graphql', {
    method: 'POST',
    headers: {
      'Authorization': `Bearer ${accessToken}`,
      'Content-Type': 'application/json'
    },
    body: JSON.stringify({ query, variables })
  });
  
  const result = await response.json();
  
  if (result.errors && result.errors.length > 0) {
    const error = result.errors[0];
    console.error(`GraphQL Error: ${error.message}`);
    console.error(`Code: ${error.extensions?.code}`);
    throw new Error(error.message);
  }
  
  return result.data;
}
```

After the JSON is parsed, the condition tests that `errors` exists and is not empty. When it holds, the function takes the first entry only, logs its message and its code, and throws an `Error` carrying the message. Given the sample response, it would log "GraphQL Error: User not found" and "Code: NOT_FOUND" before throwing. With no errors present, the caller receives `result.data`.